"They graduate able to generate code but not reason about it." That is one computer science teacher's view of students who rely on AI autocomplete, which she says stops the metacognitive loop (thinking about one's own thinking) from closing. Over two years at Universidad del Desarrollo in Concepción, Chile, she says she watched more students pass tests without understanding their code. The teacher, Paula Vásquez-Henríquez, studies student–AI interaction patterns for an AI PhD. Her response was Maieutic, third in the Built with Opus 4.7 hackathon.